Shortlisting venues and caterers takes a wedding-planning company's staff days, so its developer wants an agent that works through each couple's brief inside one session and chooses its own actions. She starts listing the general abilities she would have to supply before the agent could do anything.

Claude Managed Agents changes that list. It provides a built-in toolset, and Claude uses those tools autonomously within a session, so she does not begin from an empty toolbox.

Her company also has a private vendor database that only her own function can reach. A function like that is a custom tool, and Claude Managed Agents has its own way of adding custom tools. She should follow that Managed Agents method, described on its Tools page together with the built-in toolset, and not assume that the steps she knows from Messages API requests carry over.